**Archiving a deployment from the shell, with no JSON body**

No payload has to be written to archive a deployment, a configured instance of an agent in the Claude Managed Agents beta. With a deployment ID and an Anthropic API key in environment variables, an empty POST does the job:

```bash
curl https://api.anthropic.com/v1/deployments/$DEPLOYMENT_ID/archive \
    -X POST \
    -H 'Content-Length: 0' \
    -H 'anthropic-version: 2026-10-21' \
    -H 'anthropic-beta: managed-agents-2026-04-01' \
    -H "Authorization: Bearer $ANTHROPIC_API_KEY"
```

This command reaches the Claude API's Archive Deployment endpoint.